**Q: My team uses Claude Code through Claude Models on Google Cloud (Anthropic managed). How do I keep an update from switching everybody to a newer model overnight?**

Pin the model IDs. With pinned IDs, a Claude Code update won't move the whole team to a newer model at the same moment. Add the pinning variables to the same `env` block that holds `CLAUDE_CODE_USE_ANTHROPIC_GOOGLE_CLOUD`, `ANTHROPIC_GOOGLE_CLOUD_PROJECT`, and `ANTHROPIC_GOOGLE_CLOUD_WORKSPACE_ID`:

```json
{
  "env": {
    "ANTHROPIC_DEFAULT_OPUS_MODEL": "claude-opus-5-5",
    "ANTHROPIC_DEFAULT_SONNET_MODEL": "claude-sonnet-5-5",
    "ANTHROPIC_DEFAULT_FABLE_MODEL": "claude-fable-5-1",
    "ANTHROPIC_DEFAULT_HAIKU_MODEL": "claude-haiku-4-5-20251001"
  }
}
```

Those values are examples. Swap in whichever Claude API model IDs you want your team to run.